**Q: Our users have different access levels, so I figure we need a separate agent per permission level. Is there any way around that?**

A separate agent per level isn't required. Anthropic's October 2026 article on folding subagents into the main loop puts permission checks in the tools: each tool checks what the calling user may see or do and returns a plain refusal the model can read, so one loop can serve users with different access. This mirrors Anthropic's advice on preconditions, which is to limit hard preconditions and move any needed ones into the tools. If step Y needs X's output, Y's tool checks for that output and returns an instruction the model can act on.